**List Project Tag Keys and Get Project Tag Key (Claude beta API)**

List Project Tag Keys, in the Claude beta API, returns an organization's project tag keys with the newest first. Get Project Tag Key returns a single key by its `{project_tag_key_id}`, and it works on a key whether or not that key has been archived.

```
GET /v1/organizations/apps/project_tag_keys
GET /v1/organizations/apps/project_tag_keys/{project_tag_key_id}
```